A podcast network writes show notes with Claude on Google Cloud's Agent Platform. New episodes go through live requests, and the back catalog runs through batch prediction. The lead developer wants to know which of these exchanges would be copied into the network's own cloud storage.

Enterprise Frontier Safeguards (EFS), currently in beta, is the feature in question. It puts encrypted copies of the prompts and responses it covers into Cloud Storage buckets in the customer's Google Cloud project. Coverage is narrower than all Claude traffic. Only the endpoints and models listed in the setup guide from the Anthropic account team are included, so the developer checks the live endpoint and model against that guide. The back-catalog jobs are outside EFS because batch prediction isn't covered. One prohibition applies to every customer: traffic that includes protected health information (PHI) must not use EFS.